The output of an image-cropping tool for Claude Fable 5.1 should be a chosen region of the image that has been both cropped and enlarged. Returning the region this way lets the model examine specific details in more depth, which matters on complex inputs such as dense charts. It also scales test-time compute, the computation spent while the model produces its answer, with image tokens.